An Owner, meaning someone with the Owner or Primary Owner role, is required for any certificate authority (CA) replacement on a Claude Enterprise MCP tunnel. The Owner opens the tunnel's page from **Organization settings > Tunnels** in claude.ai (https://claude.ai/admin-settings/tunnels), checks **Certificates**, and creates setup tokens under **Setup tokens**. The operator also needs a terminal with OpenSSL 3 and access to each install. For `helm upgrade`, have the chart version and digest from your records, or a recovered digest.